**`"type": "continue"` requests are outside sticky routing**

`"thread": {"type": "continue", ...}` marks a request that extends a stored Claude API message thread (beta header `message-threads-2026-08-12`). Such a request has no connection to sticky routing, the server-side fallback behavior that for about an hour might send create requests straight to a fallback model. A continue request doesn't trigger it, and it isn't routed by it. Sticky routing is also absent altogether when your organization or workspace uses zero data retention or customer-managed encryption keys.